**Q: My `server.py` ends with `mcp.run()`. How does Claude Code actually talk to the server after that?**

Calling `mcp.run()` in the MCP Python SDK starts the server over stdio, which is short for standard input and output.

```python
if __name__ == "__main__":
    mcp.run()
```

An app such as Claude Code starts your server as a program on the same computer. The app sends messages to the server through the server's standard input, and the server answers through its standard output. Since standard output is the reply channel, only MCP messages can go there. Python's `print()` writes to the same place, so use the `logging` module, which writes to standard error, when you want to see what a tool is doing.